A strategy director is weighing whether another company would suit her firm as an acquisition. She needs more than its numbers: she wants to see how it compares with peers, how well it fits, and what combining the two would involve.

The listing for the S&P Global plugin for Claude shows a request of this kind as an example of generating a company tear sheet on demand:

"Make a corporate development tear sheet on BNY Mellon"

According to the listing, the result is a cleanly formatted document with four parts: financials, peer comps (comparisons with similar companies), fit analysis, and integration considerations. The content is sourced from S&P Capital IQ. Those parts line up with her questions, so she can follow the same wording, keeping "corporate development tear sheet" and naming the company she is studying in place of BNY Mellon.